**Stopping a streamed response early in Ruby**

Sometimes a program has read enough of a response before it ends. In the Anthropic Ruby SDK, the HTTP stream under a `MessageStream` (returned by `client.messages.stream`) is cancelled on its own once all events are exhausted. Leaving the loop with `break` while consuming the stream cancels it as well:

```ruby
stream.each do |event|
  break if event.is_a?(Anthropic::Streaming::ContentBlockStopEvent)
end
```

For an explicit early shutdown that aborts the request, the method to call is `stream.close`.